Accordion is a financial consulting firm and a service partner on the Claude Marketplace, the claude.com directory where certified experts are listed for rolling out Claude across an organization. Its tier there is Select. Accordion works with private equity sponsors and with the finance teams of those sponsors' portfolio companies.